An architect keeps site photographs, sketches and survey notes on her laptop, and she would like an AI agent's memory to account for them without having to upload the whole folder. She asks whether the files have to leave her computer. The listing for Emem, a plugin in the Claude marketplace that it describes as signed-in memory for AI agents, says they need not: "files can stay on your machine with only their tokens sent." So her photographs and sketches can remain on the laptop while just their tokens are transmitted. The same listing says Emem keeps notes, files and observations private to the user's account, which covers what she records about each site.